**Fetching the right build of the registry publisher for a runner**

To match the runner's platform, the example MCP Registry workflows for GitHub Actions lowercase `uname -s` for the operating system and rewrite `uname -m`, turning `x86_64` into `amd64` and `aarch64` into `arm64`. Two files are then downloaded from `https://github.com/modelcontextprotocol/registry/releases/download/${MCP_PUBLISHER_VERSION}` (stored as `base_url`, with the variable naming the pinned release): the archive and its Sigstore verification bundle. The archive name, stored as `archive`, is `mcp-publisher_${os}_${arch}.tar.gz`. The registry is currently in preview.

```bash
curl --fail --location --silent --show-error --output "$archive" "$base_url/$archive"
curl --fail --location --silent --show-error --output "$archive.sigstore.json" "$base_url/$archive.sigstore.json"
```